**Q: Can I just paste my Windy key into the vault YAML for the road trip planner? Seems simpler.**

No. In the road trip planner quickstart from `anthropics/claude-quickstarts`, secrets reach the vault only through the heredocs in `agents/setup.sh`. A heredoc is a block of inline input that a shell script feeds to a command.

The quickstart's CLAUDE.md says never to write a vendor key into a YAML file or an agent file, because `ant apply` sends those files whole. It also rules out passing a key as a CLI flag. This applies to both vendor keys, National Park Service and Windy. Run `./agents/setup.sh`, which adds them to the vault as credentials and skips any that the vault already holds.